**3D Print Designer: an overview**

3D Print Designer is a plugin listed in the Claude marketplace. It turns a written description of a physical part into a file that a 3D printer can use. A person says what they need, for example a bracket, a box or a spacer, and receives the result as an STL or 3MF file, the two output formats that the listing names.

The design passes through an intermediate form before it becomes a printable file. Claude writes it as OpenSCAD code, so the shape of the part is expressed as text. Claude then checks two things about the result: a picture of the part and its measurements. Along with the printable file, the user is handed the OpenSCAD code itself, which lets them change the design later.

Two components make up the plugin. The first is named Pagespool for OpenSCAD, and it connects to the address api.pagespool.com. The second carries the lowercase, hyphenated name 3d-print-designer, which is close to the plugin's own title but refers to one piece of the package.

A request to 3D Print Designer therefore starts with words and ends with two things in the user's hands: an STL or 3MF file for the printer, and the OpenSCAD code that describes the part for any future revision.